**Where the "@" autocomplete gets its document names**

A user of the Claude Academy example application for the Model Context Protocol (MCP) refers to a document by writing something like "@report.pdf". To offer suggestions, the application code must know which documents exist. It gets them through its MCP client, which performs a read against the MCP server and hands the document names back. The thing being read is a resource, a piece of server-exposed data, and its URI is `docs://documents`.